**Walk me through it: the conversation has appended system messages, one turn must run on Claude Sonnet 5, then we go back.**

Claude Sonnet 5 doesn't accept mid-conversation `role: "system"` messages, so handle that turn like this:

1. Build its request from your history with those messages filtered out, keeping everything else, thinking blocks included.
2. Put the instructions and tools that are still in force into its top-level `system` and `tools`.
3. Leave the stored history untouched, system messages and all.
4. When you return to a model that accepts them, send the full history again.

`prefix_diff.py`, which compares consecutive request pairs, may flag the switch pairs. If the omitted system messages are the only difference, that flag is not a finding.